**Test plan: a homemade refusal handler for Claude Opus 5**

The component under test deals with refusals, meaning requests that Claude declines, using only application code. It notices a refusal from Claude Opus 5, resends the request to Claude Opus 4.8 with no credit token (the token that redeems fallback credit), and keeps the conversation on that second model.

1. **Detection and resend.** Simulate a refusal from `claude-opus-5`. Expect one new request whose `model` is the ID of Claude Opus 4.8 on the platform in use.
2. **Thinking setting.** Claude Opus 4.8 runs without thinking when the request has no `thinking` field. If the product needs thinking, expect `{"type": "adaptive"}` on both the first request and the retry.
3. **The turn after the retry.** Send a follow-up message. Expect it to go to Claude Opus 4.8, because the model recommended for later turns is the fallback model that answered.
4. **A deliberate return.** Move the conversation back to Claude Opus 5. On the model that was first requested, Claude reads both models' thinking, here its own blocks and those from Claude Opus 4.8. The exception is a set of model pairs that work only on the cloud platforms listed under Preserved thinking, so check that list for the pair and the platform before asserting this result.
5. **Known trouble spots.** Developers who work with refusals and fallback commonly troubleshoot three problems: empty responses, repeated refusals, and refusals that no fallback retried. Write one case for each. Feed the handler an empty response, then a refusal from both models in turn, then a refusal on a code path that skips the retry, and confirm that the user sees a clear message every time.